Three ratings are attached to every trouble a project might meet: likelihood on a Low/Medium/High scale, impact on the same scale, and whether it might surface early, mid or late. The scenarios being rated fall into five groups, namely technical failures such as a signal that is too low, biological surprises, competition from someone who scoops the work, resource issues of funding, equipment or access, and timeline pressures. This exercise is Phase 1, Anticipate Failure Modes, in the Adversity Response Planning skill of Anthropic's Bio-Research plugin.